One model gave up 4.3 points across two steps down, while another fell from mean F1 0.827 to 0.489 in a single step. Both results come from Anthropic's internal defect-search benchmark on Claude Managed Agents, with each model working alone. The first is Claude Fable 5.2 moving from `high` to `low` effort, which saved 37%. The second is Claude Opus 5.5 moving from `medium` ($200 per run) to `low` ($38). Claude Opus 5.5 handled `high` to `medium` better, saving 15% for 2.3 points. The setting being changed in every case is effort.